A corporate development manager has five years of projected operating profit for an acquisition target. What she needs is the cash that those operations generate, and she wants the adjustments made in the right order.

In Anthropic's financial-services GitHub repository, the model-builder plugin's `dcf-model` skill tells Claude to build unlevered free cash flow in this sequence:

```
EBIT
(-) Taxes (EBIT × Tax Rate)
= NOPAT (Net Operating Profit After Tax)
(+) D&A (non-cash expense, % of revenue)
(-) CapEx (% of revenue, typically 4-8%)
(-) Δ NWC (change in working capital)
= Unlevered Free Cash Flow
```

The build starts from EBIT, earnings before interest and taxes, and subtracts taxes to reach NOPAT. Depreciation and amortization (D&A) is added back because it is a non-cash expense. Capital expenditure (CapEx), typically 4-8% of revenue, is then subtracted, followed by the change in net working capital (NWC).